**Claude Opus 5.6 and Claude Sonnet 5.6 in Claude Code**

Claude Opus 5.6 and Claude Sonnet 5.6 are the two models that Claude Code, Anthropic's agentic coding tool, added in version 2.1.354. Opus 5.6 has the model ID `claude-opus-5-6`, a 1M context and a listed price of $4/$20 per Mtok (million tokens). Sonnet 5.6 has the ID `claude-sonnet-5-6`, the same 1M context and a price of $2/$10 per Mtok. Each became the default for its family on most plans and providers. At that release, neither was available yet on Amazon Bedrock's Mantle endpoint (`bedrock-mantle`).